**Why doesn't `AnthropicAWS` reject a key plus a token?**

*In Python SDK v2, `Anthropic(api_key=key, auth_token=token)` raises `ValueError`. I expected the AWS client to fail likewise, yet it built fine. Which credential is it sending?*

It sends the key. The platform clients in Python SDK v2, the release for Claude API version `2026-10-21`, follow credential rules of their own. `AnthropicAWS` accepts `auth_token` alongside `api_key` and raises no error:

```python
client = AnthropicAWS(api_key=key, auth_token=token)  # sends the key
```

So a successful construction doesn't show that your token is in use. For `AnthropicAWS`, a key from `api_key` or `ANTHROPIC_AWS_API_KEY` goes out as `Authorization: Bearer <key>` in this version.